Usage reports for a genealogy research app show one odd turn: after a user attached 20 blocks of parish record transcriptions, nothing from the earlier chat was reused. The app uses Claude prompt caching with one `cache_control` breakpoint on the final block of each Messages API request.

The previous request wrote its cache entry at block 15. The new request has 35 blocks and its only breakpoint on block 35. The lookback, which searches backward for existing entries, checks 20 positions counting the breakpoint itself, so it covers blocks 35 through 16. The entry at block 15 lies one position outside, and there is no cache hit. Adding a second breakpoint at block 15 starts a second lookback window there, which finds the entry. The request then marks both block 15 and block 35 with `"cache_control": { "type": "ephemeral" }`, using 2 of the 4 breakpoints allowed.